**Q: Our managed settings deny a tool that I need in Claude Code. Command line flags usually win, so can I just pass `--allowedTools`?**

That won't work. In Claude Code, a tool denied at any level can't be allowed by any other level, and a deny in managed settings (the administrator-deployed tier) holds even when you name the tool in `--allowedTools`.

Flags can move in the stricter direction, though: `--disallowedTools` can add restrictions beyond what managed settings define.

This precedence describes how settings files and command line arguments relate to each other. Whether a deny rule holds over a mod you install is a separate question that this rule doesn't settle.